**Ran the proxy log check ten minutes after our test call through the Claude Enterprise MCP tunnel and got nothing back. Broken?**

Not necessarily, because you ran it too late to tell. On Kubernetes, this command shows whether a tool call passed through `mcp-proxy`, the tunnel stack's proxy:

```bash
kubectl -n mcp-tunnel logs -l app.kubernetes.io/component=gateway \
  -c mcp-proxy --prefix --tail=-1 --since=2m | grep "request completed"
```

The `--since=2m` flag limits the output to the last 2 minutes, which matches the rule that you run the command within 2 minutes of the call. A call made ten minutes ago falls outside that window. Ask the member to have Claude use one of the connector's tools again, and rerun the command promptly. If the line is still missing, find where the request failed.